`session_id`, the path parameter on the Claude Compliance API's session endpoints, determines which error a failed request receives. Local sessions, which run on users' machines, need a well-formed `clls_` identifier, and remote sessions, which run in the cloud, need a well-formed `cse_` identifier. A value that fails this shape test gets 400 Bad Request. A correctly formed value that matches no session the key can read gets a 404 with the type `not_found_error`.